One query cannot show everything a stolen Admin API key did, and one ID cannot match it all. In the Claude Compliance API's Activity Feed, the key's Compliance API calls (apart from those that leave no activity) are found by passing `activity_types[]=compliance_api_accessed` and keeping, client-side, entries with `actor.type` `api_actor` and the right `actor.api_key_id`. Its Admin API calls sit under other activity types, so drop that filter. Then keep entries with `actor.type` `admin_api_key_actor` and compare a differently prefixed identifier, `actor.admin_api_key_id`.